Before approving a batch of product clips, a marketing manager needs to know what each one will use up and whether longer clips are cheaper per second.

The QuickDesign skill, from the quickdesign plugin in anthropics/claude-plugins-community, states that Seedance 2.0 cost is linear per second. The rate is about 40 credits per second for 1080p reference-to-video (R2V). The skill reports these figures as validated empirically:

| Duration | Cost (credits) |
|---|---|
| 4-5s | 160-200 |
| 8s | 320 |
| 11s | 440 |
| 12s | 480 |
| 13s | 520 |
| 14s | 560 |
| 15s | 600 |

Because the relationship is linear, a longer clip earns no discount in these figures, and each added second costs roughly another 40 credits. The manager can estimate a 1080p R2V segment by multiplying its seconds by about 40.